In-house legal teams tracking privacy law outside the EU and California have seven further regimes to watch: Brazil's LGPD, South Africa's POPIA, Canada's federal PIPEDA, Singapore's PDPA, Australia's Privacy Act, China's PIPL and the United Kingdom's UK GDPR. That list comes from the `/compliance-check` skill in Anthropic's legal plugin (repository anthropics/knowledge-work-plugins), where it follows the overviews of GDPR and CCPA/CPRA. Because regulatory requirements change often, the skill tells readers to confirm them against authoritative sources, and it says that it offers no legal advice.